A fitness coaching app identifies the member on the opening request of each chat, but a refactor leaves that identifier off the follow-ups. Second turns now fail with a 404, and the developer's handler responds by resending the whole history.

The chats are message threads, in beta on the Claude Messages API with the `message-threads-2026-08-12` header, and the identifier is a `passthrough` user profile ID. The API compares that ID with the create request that started the thread. Adding one, changing it, or leaving it out returns `thread_not_found`. The same `passthrough` ID has to appear on every request of the thread, or on none of them.

Because this mismatch was accidental, the better repair is to restore the correct ID and retry the continue request. Replaying the full conversation in a new create request can lose earlier thinking blocks.